With `permissions.blockReadsOutsideWorkingDirectories` on in Claude Code v2.1.257 or later, file-reading commands and commands the shell parser can't trace would ordinarily prompt you. They can go to a classifier model instead, unsandboxed retries aside, when two connection conditions hold: you connect directly to the Anthropic API, and server-side review is in use. This is how auto mode handles them, and plan mode can do likewise while the classifier is reviewing commands.